**My prompts were tuned on Claude Haiku 4.5. A newer Haiku should behave the same way, so there's nothing to reread, right?**

There is something worth reading. Claude Haiku 5.5 (`claude-haiku-5-5`) has behavioral differences and prompting patterns of its own, and Anthropic describes them in a dedicated guide titled "Prompting Claude Haiku 5.5". Go through it before assuming that prompts tuned on another model carry over unchanged.

That guide deals with how you write prompts. Code changes are handled separately, in the migration guide for Claude Haiku 5.5. One difference to plan for either way is token counting: the same prompt text comes to approximately 30 percent more tokens on Claude Haiku 5.5 than on Claude Haiku 4.5.